Asking for shorter answers is a cost lever on the Claude API for two reasons. Output tokens cost five times as much as input tokens on Claude Haiku 5.5, Claude Sonnet 5.5, Claude Opus 5.5, Claude Fable 5.2 and Claude Fable 5.1. In addition, within an agent loop every token the model writes returns as input on each later turn, so a long answer is paid for repeatedly.